**Lab exercise: create an advisor, break it, and watch it work**

You need access to Claude Managed Agents (beta, header `managed-agents-2026-04-01`) and the Python SDK. Amazon Bedrock won't work for this lab, as it has no `multiagent_20261001` type or advisor models.

**Part 1.** Create an agent whose primary thread can consult an advisor, a second model that offers guidance mid-turn.

```python
agent = client.beta.agents.create(
    name="Backend engineer",
    model="claude-sonnet-5",
    system="You implement backend features end to end. Consult the advisor before major backend design decisions.",
    multiagent={
        "type": "multiagent_20261001",
        "subagents": {"type": "disabled"},
        "workflows": {"type": "disabled"},
        "advisor": {"type": "enabled", "model": "claude-opus-5-6"},
    },
)
```

The two `disabled` lines make the agent do all the work itself. Without them, both settings default to enabled, and the agent could delegate to inline agents and start workflow runs.

**Part 2.** Provoke two errors. Save an agent whose model is more capable than its advisor, and expect a 400 validation error; an invalid pairing also blocks session creation. Then enable `subagents` and list an agent literally named `anthropic.advisor` in `predefined_agents` while `advisor` is on. That gives a 400 too, as it would under `workflows`. The advisor itself can't be listed in either place.

**Part 3.** Start a session with the working agent, assign a design-heavy task, and record the events of any consultation. The platform spawns a thread that terminates itself, usually emitting `session.thread_created`, `session.thread_status_running`, `agent.thread_message_received`, `session.thread_status_idle` (`stop_reason: end_turn`), then `session.thread_status_terminated`. Note where the advice lands. It isn't guaranteed to precede the last two events, so they are no evidence of delivery.

**Part 4.** Search the session's stream for an `agent.thread_message_sent` event belonging to the consultation. None appears, because the platform composes the advisor's input. List the advisor thread's own events and you'll find that event type there, holding the advice, which `claude-opus-5-6` shows to clients as a redacted placeholder.